**January 22, 2027 end-of-life for two Managed Agents model strings**

January 22, 2027 is the end-of-life date for two model identifiers that can be passed as `model` when creating an agent in Claude Managed Agents, a beta feature of the Claude API reached through `POST /v1/agents`. The recommended replacement for both is `claude-opus-5-5`. The deprecated identifiers that the date applies to are `claude-opus-4-5` and its dated counterpart, `claude-opus-4-5-20251101`.